**Q: Indentation nit, or does it matter? A colleague wants to move the `events.list` call above the `with ... stream` line in our Python client. Claude Managed Agents, async tools turned on at session creation.**

It matters, so leave the call inside the block. A Managed Agents stream delivers only events that occur after it opens. With the list call placed first, an event that lands between the list and the opening of the stream would be in neither. Anthropic's example client opens the stream and then reads the history:

```python
with client.beta.sessions.events.stream(session.id) as stream:
    history = [e for e in client.beta.sessions.events.list(session.id) if e.processed_at]
```

Keep the filter too: only events whose `processed_at` is set go into `history`. An event can show up in both the history and the stream, so record the event IDs you've handled and skip repeats.